**`max_tokens` in the Claude Messages API**

`max_tokens` is a numeric body parameter of `POST /v1/messages` that sets the maximum number of tokens Claude generates before stopping. The smallest allowed value is 0. It is a ceiling rather than a target, because the model may finish before reaching it. The largest value the parameter accepts is not universal: different models have different maximums.

```json
{"max_tokens": 1024}
```

The snippet shows only this field of the request body.